**Extracting an org chart: how do employees contain employees?**
*My `employee` definition has a `reports` array of more employees.*

Recursive schemas aren't supported by Claude structured outputs, the feature that binds a response to a JSON Schema. Recursion through `$defs` or `definitions` returns a 400 error. The Claude API does accept a root reference, `"$ref": "#"`, outside those two keywords, but recursion remains unsupported even so.

Ask for a flat array in which every item names its parent, then assemble the hierarchy in code:

```json
{
  "type": "array",
  "items": {
    "type": "object",
    "properties": {
      "name": { "type": "string" },
      "manager": { "type": ["string", "null"] }
    },
    "required": ["name", "manager"],
    "additionalProperties": false
  }
}
```

Claude 5.5 and earlier models follow some different rules and limits.